**Why unknown paths return 404 in the copilot-kit-ag-ui demo**

A 404 for an unrecognized path is expected behavior from the server of Anthropic's CopilotKit finance assistant demo. No catch-all route exists to send arbitrary URLs to the single-page application (SPA). The root path is different: requesting it yields the build output `web/dist/index.html`. Both behaviors are documented for the `GET :8799/` probe in the `verify` skill of copilot-kit-ag-ui, found under `managed-agents/` in the claude-quickstarts repository.